**Our corporate proxy decrypts TLS. Should I just bake its root cert into every MCP tunnel image to be safe?**

No, add it only where needed. In Claude Enterprise, an MCP tunnel image must trust the certificate authority (CA) of a TLS-intercepting forward proxy when that proxy inspects the image's connections. You give it that trust by building your own copy of the image with the CA added.

The same trust is what lets the forward proxy read tunnel tokens, such as the setup token and the connect token. First decide what the proxy inspects: either you exempt the tunnel client, or the proxy inspects all connections. Then build only the images that this choice requires and leave any other image as published.